If a Claude Managed Agents agent still has workflows enabled after you deleted the `workflows` lines from its Terraform configuration, the Anthropic Terraform provider is working as designed. An omitted setting leaves the agent with its current value, and that applies equally to `subagents` and `advisor`. Put the setting back inside the agent's `multiagent_20261001` object, the key of its `multiagent` argument, and switch it off with `disabled = {}`:

```hcl
workflows = { disabled = {} }
```